On paper, the file layout for a video game studio's patch-notes writer looked obvious: glossary first, then template, then tone guide. In real use Claude opens the template before the glossary and skips the linked tone guide.

The layout is an Agent Skill, a main `SKILL.md` with references to further files. Skill authors should iterate on observations of how Claude actually uses the Skill, not on assumptions about how it ought to.

Both behaviours have names. An unexpected exploration path is Claude reading files in an order the author didn't anticipate, which might indicate that the structure is less intuitive than thought. A missed connection is Claude failing to follow a reference to an important file, which might mean the link needs to be more explicit or prominent.

The developer reconsiders the structure, gives the tone guide a more prominent link, and observes again.